Priya has written a plugin folder called `expense-reports` on her laptop, with a manifest and one skill. She wants to see it working before any of it goes to GitHub, and she'd rather not push half-finished files just to find out whether they load.

Claude Code can load a plugin straight from a working copy. A plugin is a folder that packages skills, MCP connectors, commands, and agents so that people add them together. The `--plugin-dir` flag starts a session with that folder loaded. Priya opens a terminal in the folder that contains `expense-reports` and runs:

```bash
claude --plugin-dir ./expense-reports
```

The path points at the plugin folder itself, so she swaps in her own folder name for any other plugin. She needs Claude Code installed, and she can do this test before pushing anything.